**Claude for Life Sciences and the organizations that trust it**

Claude for Life Sciences is, according to Anthropic, trusted by organizations like Eli Lilly, AbbVie and Sanofi to accelerate scientific discovery. The three names are given as examples. Anthropic makes the claim in its Enterprise AI Transformation Guide for Life Sciences, where learning about Claude for Life Sciences is one of the next steps suggested to readers ready to begin an AI transformation.